`/feature-dev` is the command that starts the workflow of Anthropic's Feature Development Plugin. It accepts a description of the feature to build:

```bash
/feature-dev Add user authentication with OAuth
```

It can also be entered with nothing after it:

```bash
/feature-dev
```

In both forms the command launches a guided workflow of 7 distinct phases and leads the user through the entire process interactively.